`user.interrupt` is the client's stop control for an outcome, the iterate, grade and revise loop that Claude Managed Agents (beta) runs against a rubric. On receipt the outcome is paused and marked `result: "interrupted"`, and the session becomes `idle`. From there the client can send a new `user.define_outcome` or an ordinary conversational turn. One state defeats the event: a session paused at its budget (`budget_reached`) accepts the interrupt, ignores it and keeps the outcome active.